Claude Haiku 5.5, Claude Sonnet 5.6 and Claude Opus 5.6 each offer a 1M context, 128K max output and a default effort of `medium` on the Claude API, where Claude Mythos 5 defaults to `high`. Per million tokens (input / output), Haiku 5.5 starts from $0.10 / $0.50, Sonnet 5.6 costs $2 / $10 and Opus 5.6 costs $4 / $20. Sonnet 5.6 and Opus 5.6 have always-on adaptive thinking and an October 2026 knowledge cutoff. Haiku 5.5 has adaptive thinking and a June 2026 cutoff.